**Review comments: "Trim old file-tool traffic from the coding agent"**

The agent calls Claude Sonnet 5.6 through the Claude API in TypeScript. The pull request description reads: "Drop old tool results and the big arguments we passed. No summaries wanted." The diff sends beta `compact-2026-01-12` with this type:

```json
{"type": "compact_20260112"}
```

**Comment 1 (blocking).** Those two identifiers belong to compaction, which summarizes the transcript. The description asks for content to be removed and left unreplaced, and that is context editing, a different beta feature. Please call through `client.beta.messages.*`, send beta `context-management-2025-06-27`, and use the strategy `clear_tool_uses_20250919` in `context_management.edits`.

**Comment 2 (blocking).** By itself that strategy clears old tool results. You also want the arguments gone, since our write tool receives whole file bodies as parameters. The optional flag `clear_tool_inputs: true` makes the strategy clear the `tool_use` parameters as well. Suggested request fragment:

```json
{
  "context_management": {
    "edits": [
      {"type": "clear_tool_uses_20250919", "clear_tool_inputs": true}
    ]
  }
}
```

**Comment 3 (needs a test).** Claude Sonnet 5.6, like Claude Opus 5.6, gets no warning before tool results are cleared. Our agent reads the task specification through a tool on its first turn and depends on it to the end. Either add a long-run test showing that the model saves what it needs to memory before the clearing happens, or list that tool in `exclude_tools`.

**Author's reply.** Switched the beta and the strategy type, added `clear_tool_inputs`, and put the specification-reading tool in `exclude_tools`.